**Q: After a real run of the healthcare contracts skill, I grouped findings by worker and the time ranges overlap. That means the workers really ran in parallel, yes?**

Yes. The contracts `verify` skill in anthropics/healthcare checks parallelism with this query, and the windows should overlap rather than chain end-to-start:

```
sql "SELECT worker, min(created_at), max(created_at) FROM findings WHERE run_id='<id>' GROUP BY worker"
```

Reader agents have a limited role in this design. The `sweep.mjs` script runs one toolless extraction per document, and reader agents handle only the rescue pass, which picks up what those extractions can't finish, and surfaces with no CLI. They are launched as plain parallel Agent calls in one message, 10-wide (`getMaxToolUseConcurrency`).